A reviewer at an advisory firm doubts one fund's reported value in a meeting brief and wants to find it in the original document. The `/alts-brief` skill in Anthropic's Claude for Financial Advisors plugin keeps that trail intact, so that anyone reviewing the brief can check a figure against the platform that gave it. When a platform read returns a citation after a value, Claude is told to keep it beside that figure or in a numbered note under the table that the figure points to. The citation is never moved to another figure and never dropped. It always names the platform and keeps its citation id and page. Claude carries it in the form the read gave, adds the platform's name where that form lacks it, and may shorten only the document's name.